While debugging an agent that checks a freight-tracking portal, a developer scrolls through the conversation and finds an access token sitting in a request URL. A few lines down, one console message runs for several screens. His executor had passed the browser's logs straight through to Claude.

With the browser use tool (`browser_toolset_20260801`), your application runs each call in its own browser and builds the result. That includes the optional `read_console` member, which returns console entries, and `read_network`, which returns network requests. Those entries are page-controlled, and they often contain secrets such as tokens in request URLs.

Add two steps before returning either result. First, redact credential-like values that you don't want in Claude's context, for example by masking the token in that URL. Second, truncate very long entries. Both belong in the executor, ahead of the tool result going back to the API.